**Q: I manage our Google domain. Can I roll out Claude for Google Workspace to just one department, and how do I pull it back later?**

Yes. Claude for Google Workspace is the beta extension that adds a Claude sidebar to Google Docs, Sheets, and Slides, and Google Workspace admins decide who can install or use it. You have two levers in the Google Workspace Marketplace: allowlisting the app, and installing it as an admin. You can scope access to the whole domain, to groups, or to organizational units, so a group or organizational unit covers your single-department rollout.

To withdraw it, uninstall it from the Admin console, which removes it for everyone. The people who use it sign in with a Claude account, and the beta is available on Pro, Max, Ultra, Team, and Enterprise plans.